**Questions and answers on ratings and wording in the performance-review skill**

These answers describe the `performance-review` skill in the human-resources plugin of Anthropic's anthropics/knowledge-work-plugins repository, chiefly its calibration prep template, which a manager fills in before a calibration group discusses a team's ratings.

*What spread of ratings does the template compare a team against?*
Its Company Target column shows about 15-20% for Exceeds Expectations, about 60-70% for Meets Expectations and about 10-15% for Below Expectations. As an illustration, a team of ten with three people rated Exceeds would show 30% in that row, above the ~15-20% range.

*Which ratings get raised for discussion?*
The template offers three sample reasons: the rating is borderline, it is the employee's first review at their level, or the employee recently changed roles.

*What supports a promotion case?*
Each promotion candidate needs a justification consisting of evidence of next-level performance.

*Which compensation actions can be listed for calibration?*
There are four: promotion, equity refresh, market adjustment and retention. Each comes with a stated reason.

*How should a criticism be worded?*
The skill's tip is to address behaviors, not personality. It contrasts "Your documentation has been incomplete," which describes behavior, with "You're careless," which describes the person.

*What does useful development guidance look like?*
It names an action. The skill calls "Improve communication" vague and treats "Present at the next team all-hands" as actionable.